Sometimes a user starts exporting from Claude Desktop on third-party (3P) and the process ends early, leaving no zip file behind. A repeated failure is the signal to switch methods and have an administrator copy the user's data folders to the new device. Before going that far, the user makes one more attempt from the app by clicking **Try again**.